How does a session's production container on a self-hosted Claude Managed Agents server receive its one-session credential, the work item's secret? It gets the secret through a file whose read permission is limited to the container's own user. As an example, the code that starts the container sends the secret over standard input, the container saves it to the file, and only then does the worker start. Where you would otherwise set `ANTHROPIC_WORK_SECRET`, you set `ANTHROPIC_WORK_SECRET_FILE` to the location of that file.